The `agents/` directory of enterprise-devops, the sample plugin in the plugin-structure skill's advanced example (plugin-dev plugin, anthropics/claude-plugins-official), is divided by role into two folders of Markdown files. `agents/orchestration/` contains deployment-orchestrator.md and rollback-manager.md, while `agents/specialized/` contains kubernetes-expert.md, terraform-expert.md and security-auditor.md. Both folders are listed in the plugin's manifest, `plugin.json`:

```json
"agents": [
  "./agents/orchestration",
  "./agents/specialized"
]
```